Every morning, an agent at a community theater builds the rehearsal schedule, and a small script in its cloud sandbox calls the Claude API to phrase reminder messages. The script has never errored, so its developer assumes it can stay where it is.

The agent runs on Claude Managed Agents, a beta that uses the `managed-agents-2026-04-01` header, and its sandbox is a `limited` one. The Claude API rejects some calls that come from code in `limited` cloud sandboxes, and any such code that calls the API needs a migration. Many of the affected calls are still accepted before December 14, 2026, which means a clean run today shows only that the call hasn't been rejected yet. The developer should find the keys the script uses, list the affected calls and move them out of the sandbox before that date.